An internal auditor is writing up how her company keeps developers from approving their own work. She wants to know how the tooling decides who wrote a change and how far that decision can be trusted.

In Anthropic's pr-review-crew quickstart, the check `review-crew / people` counts approvals only from people who wrote none of a pull request's commits. It learns who wrote a commit from the commit's author and committer, as GitHub links them. Her write-up should note two limits. Because authorship comes from those links, someone can pass as another person. GitHub also lists at most 250 commits, which matters for very long pull requests. One exclusion holds separately from commit authorship: the person who opened the pull request never counts.